Infringement-triage, a skill in the ip-legal plugin of Anthropic's claude-for-legal repository, carries a warning about acting on its output without attorney review. It counts four things as acting: sending a cease-and-desist, refusing to stop, filing suit, or deciding not to. According to the skill, doing any of these unreviewed is how companies end up on the wrong side of fee awards, Rule 11 sanctions, declaratory-judgment actions and, in patent matters, treble damages.